**Briefing: record checks in the claude-for-manufacturing consolidated dataset**

When the `data-consolidate` skill of the claude-for-manufacturing plugin joins plant records, the failures are sorted into numbered mismatch classes. Three tabs carry rules about records that disagree with each other.

On `production_output`, a row stands for one work order on one shift of one production day and holds qty good, qty scrap, shift and production day. A second row for the same work order, shift and day is a duplicate key, class 8. A row for that work order on a different shift is not a duplicate.

On `routings`, the `routing_mismatch` column takes `no_matching_part` when the item master lacks the routing's part, which is class 1. It takes `revision_mismatch` when the routing was written for a revision other than the one being quoted or held as current, which is class 4 and has no automatic fix. Otherwise it is null. A routing whose `part_revision` is null is reported as revision-unknown; nobody may read the null as "current" or assume a match with the drawing.

On `ncrs`, each row is one NCR (nonconformance report), with NCR ID, found at, description verbatim, status and customer, joined on production work order, part and lot. An NCR export lands on this tab, and the NCR-to-work-order check runs there. It compares the NCR's part with the part the ERP holds for the cited work order, and the NCR's date with that work order's first recorded output. The `ncr-writeup` and `root-cause-capa` skills continue to read the raw export for the record as written, and consult the tab to learn whether its part label can be trusted.